**Worked example: renting or buying with the Zillow plugin for Claude**

Consider a person who is moving within the United States, owns a dog, and has not decided whether to rent or buy. The Zillow plugin, which can be added to Claude from the Claude marketplace on claude.com, is presented there as a way to "Search homes, rentals, neighborhoods, and affordability." The steps below follow the capabilities that its listing claims.

1. **Getting started.** The person adds the plugin to Claude. Signing up with Zillow is not a step, because the listing states that a Zillow account is not required.

2. **Looking at rentals.** The listing says that the plugin searches millions of U.S. homes and rentals. For a rental, the person sets a price filter, applies the pets filter because of the dog, and uses the commute time filter to stay near a new job.

3. **Looking at homes.** The same search covers homes as well. Here the person turns to the other three filters that the listing names: home type, schools and amenities.

4. **Working out the budget.** To judge whether buying is realistic, the person asks for two calculations that the plugin offers. One is home affordability, and the other is the monthly mortgage payment. According to the listing, these calculations use live rates from Zillow Home Loans.

At the end, the person has a set of rentals, a set of homes, and a monthly mortgage figure to place beside the rental prices.